Finding what is slow on a page can start with telling Claude, "Record a performance trace while I scroll the page and tell me what's slow". For network activity the request can be "List all network requests made when the dashboard loads", and for an audit, "Run a Lighthouse audit on this page and summarize the results". These are example prompts for Chrome DevTools MCP, the Claude marketplace plugin for controlling and inspecting a live Chrome browser.